**What mattered most in Jamf's comparison**

Long-form drafting, complex analysis and situations calling for careful reasoning were the tasks that Jamf, the Apple device management company, weighted most heavily when comparing enterprise AI platforms. Large documents and technical content were another consideration, and there the context window turned out to be significant. As Anthropic's case study tells it, the option that distinguished itself on response quality and nuance for Jamf's priorities was Claude.